With Enterprise Frontier Safeguards (EFS, beta on Claude Platform), the organization's own logs are the evidence of who reaches its Amazon S3 bucket and its customer-managed key. AWS CloudTrail should show a different Anthropic account for each. `AssumeRole` calls into the bucket's IAM roles come from the account in your setup file, which the Claude Console's files give as `804820989669`. Calls to the key come from `915198916910`. Report any other caller to your Anthropic account team.